A developer who has submitted a batch to the Claude Message Batches API and no longer wants it processed needs only the batch's ID. With the Anthropic Python SDK, passing that ID to the cancel method produces a batch object whose `processing_status` value is the string `"canceling"`, spelled with one "l". The method is `client.messages.batches.cancel`:

```python
batch = client.messages.batches.cancel(message_batch.id)
print(batch.processing_status)  # "canceling"
```